**Last quarter we tuned effort levels and prompts carefully for Claude Fable 5.1. Is that work still valid on Claude Fable 5.2, given that people call the migration drop-in?**

It's mostly drop-in at the API level, but the tuning needs repeating. Three jobs remain after the move:

- **Effort sweep:** compare effort levels again on your own evals. Effort controls how deeply the model thinks.
- **Baselines:** measure cost and latency afresh. Claude Fable 5.2 costs $8 USD per million input tokens and $40 USD per million output tokens, against $10 USD and $50 USD on Claude Fable 5.1.
- **Instructions:** review the system prompts, skills and other instructions carried over from earlier models. In Anthropic's testing, for instance, lines asking for less thinking didn't stop Claude Fable 5.2 from thinking at `medium` effort and above.